**Pre-resizing and rescaling: two ways to use Claude's coordinates**

Pre-resizing and rescaling are the two methods for making Claude's image coordinates usable. They are needed because Claude reports pixel positions in the image it processes, which is the upload after Claude resizes it to fit the model's native resolution. Pre-resizing means shrinking the image to that size before sending it, so returned positions map one-to-one onto the file the developer holds. Rescaling means sending the original and converting the returned coordinates afterward.